A software engineer newly hired at a biotech startup has cleaned a single-cell chromatin dataset and must now fit a model. He has no sense of what sizes or training lengths to start from, or how to check the run.

The scvi-tools skill in Anthropic's Bio-Research plugin gives concrete settings in its reference for PeakVI, a deep generative model for single-cell ATAC-seq data. Once the data is registered with `scvi.model.PEAKVI.setup_anndata`, the model gets 20 latent dimensions and two layers each in the encoder and decoder. Training runs for at most 200 epochs with early stopping and a batch size of 128.

```python
model = scvi.model.PEAKVI(
    adata,
    n_latent=20,
    n_layers_encoder=2,
    n_layers_decoder=2
)

model.train(
    max_epochs=200,
    early_stopping=True,
    batch_size=128
)

model.history['elbo_train'].plot()
```

The last line is the check: it plots the `elbo_train` entry of the model's training history.